**Q: Resumed a Claude Code session, and it says the worktree binding "could not be cleared." Why?**

That wording appears when you suppress transcript writes. The binding is the link between a session and the git worktree it ran in. When Claude Code clears that binding during a resume, it records the clear in the session transcript. With transcript writes suppressed, the clear isn't recorded, so the interactive message changes: it reports that the binding could not be cleared and that Claude Code will re-check the worktree on a later resume. Expect the check to run again when you resume that conversation, because the session is still tied to the worktree.